**Q: The content Claude gave me for my weekly update was right, but the layout was nothing like what I had in mind. Did it misunderstand my request?**

Only in part. When Claude misses your format, it has understood what you want but not how you want it presented. The remedy is to show as well as tell, and there are two ways to do that. You can give Claude an example of the format, such as an earlier weekly update laid out the way you like. You can also describe the structure explicitly in the prompt, for instance: "Use bullet points with bold headers for each section."